Used to tagging colleagues in GitHub comments, Kwame put an `@` in front of a teammate's login while editing the sign-off rules for his data pipeline repository. The pull request check rejected the file with "no local has this name".

Claude Approvals, the GitHub check that reports who still has to approve a pull request, gives this message when it refuses a policy file. A local is a name that a policy file defines, and there are two fixes to consider. If the name is meant to be a local, define it in the same policy file or in a policy file above it. If it is a login or a team, write it with no `@`.

Kwame meant a person, so he deletes the `@`. The correction matters for the rest of his rules too, as a single refusal makes the whole policy file unusable.